**What is the "unified HIPAA configuration" in Claude, and can any plan use it?**

*Asked by someone new to Claude administration:* I keep seeing this phrase in our rollout notes. Is it an app we install or something?

It isn't something you install. The unified HIPAA configuration is an organization setting on Claude Enterprise plans. It is meant for organizations that handle protected health information (PHI) and that have a Business Associate Agreement (BAA) with Anthropic. So the three things that describe its audience are an Enterprise plan, work involving PHI, and a BAA with Anthropic. The Primary Owner of the Claude organization applies the setting, and once applied it restricts features in the products it includes, such as chat and Cowork (local mode), meaning Cowork running as a local session in Claude Desktop.